**Diagnostics gaps in the support-desk eval**

The `diagnostics` subagent, which reads device logs in the single-agent-loop-kit's support-desk example, had two gaps in eval coverage according to the as-tool plan of 2026-10-09. No multi-turn task had the customer giving the serial number on a second turn. The plan's optional fix was a heavy task: t16's message, then "It's SN-VAC-3391." No task made the tool error on a serial number that does not exist either. For that, the plan described a light task opening with "My vacuum SN-VAC-0000 keeps stopping".